`current_content` is the accumulator string in the Claude Cookbook's Python pattern for streaming extended thinking from Claude Sonnet 5.5. It is reset to `""` whenever a `content_block_start` event opens a new block. For every `content_block_delta` event, the handler prints the new piece with `end=""` and `flush=True`, then appends the same piece to the accumulator. Reasoning pieces come from `event.delta.thinking` and answer pieces from `event.delta.text`. The `stream` object is opened with `client.messages.stream`.

```python
current_content = ""
for event in stream:
    if event.type == "content_block_start":
        current_content = ""
    elif event.type == "content_block_delta":
        if event.delta.type == "thinking_delta":
            print(event.delta.thinking, end="", flush=True)
            current_content += event.delta.thinking
        elif event.delta.type == "text_delta":
            print(event.delta.text, end="", flush=True)
            current_content += event.delta.text
```